**Retries that fail from the shared worker**

Sofia administers Claude API access for a company where each team has its own workspace. A central retry service, running under a separate workspace, resends refused requests with the refund code attached, and each attempt returns a 400.

The code is the beta Messages API's `fallback_credit_token`, found in a refusal's `stop_details`. It refunds the cache-miss cost of retrying the refused request on the fallback model and expires 5 minutes after the refusal. Whichever retry form is used, the retry must come from the same workspace and the same platform as the refused request, and a mismatch in either is a 400. Sofia needs the retries sent from the originating team's workspace.

She also asks whether duplicate retries stack up refunds. They don't: resending a token for a prefix that is already warm in the cache is permitted but yields no additional credit.